**Giving an Agent Skill an existing file to work on**

*I assumed Agent Skills in the Claude API only generate new documents from a prompt. I have a sales workbook that I want the Excel Skill to work on. Is that off the table?*

No, Skills can take input files. The process has two steps. Upload your workbook with the Files API first. Then reference the uploaded file in your Messages API request with a container upload block. The request still needs the usual Skill setup: the Skill listed in the `container` parameter (`xlsx` with type `anthropic` for Excel) and the code execution tool in `tools`. The Files API therefore serves both directions, since it is also how you download the files a Skill creates, using the `file_id` values in the response.